"Domain-specific organization" is the second progressive disclosure pattern in the skill-creator skill from Anthropic's financial-services repository. It splits a multi-domain skill's reference content by domain, or by framework or variant, to avoid loading irrelevant context. In one example, `bigquery-skill/` keeps overview and navigation in SKILL.md and has a `reference/` folder with finance.md, sales.md, product.md and marketing.md; a question about sales metrics needs only sales.md. In the other, `cloud-deploy/` keeps workflow and provider selection in SKILL.md and has a `references/` folder with aws.md, gcp.md and azure.md; choosing AWS means only aws.md is read.